**Instructions in an added directory: CLAUDE.md can load, AGENTS.md does not**

An instruction file kept in a directory added to Claude Code with `--add-dir` is treated according to its name. If it is a `CLAUDE.md`, the engine can load it. If it is an `AGENTS.md`, it is not picked up at all. The gap exists because `AGENTS.md` support comes from a plugin, the agents-md mod, which cannot reach this loader fact through today's events; it holds under both `claude-md-or-agents-md` and `claude-md-and-agents-md`.